A meal-planning startup connected its Amazon S3 bucket in the Claude Console, and the test passed. The team launches two workspaces next week and assumes their safety data will flow to the bucket automatically.

Passing the test is not the last step for customer-owned storage in Enterprise Frontier Safeguards (EFS, in beta). The bucket has to be selected for each workspace that should keep its Sealed Safety Data there. For each of the two workspaces:

1. Open the workspace's Data retention page.
2. Select the **Enterprise Frontier Safeguards** card.
3. Choose the bucket under **Sealed Safety Data storage**.
4. Save the workspace.

On Claude Platform on AWS, also choose the bucket under **Safety Case and Transcript storage** before saving.

The change doesn't take effect right away, so the team should finish this before either workspace carries traffic that must be stored in the bucket.